**We already registered an Entra app so people can sign in to Foundry from Claude Desktop. My guess is that the Claude Office add-in can reuse it as it stands. Can it?**

Yes, for keyless Foundry it works unchanged. Claude Desktop's Foundry sign-in uses the same scope as the add-in, `https://cognitiveservices.azure.com/.default`.

The add-in uses that scope because of how it signs people in. Each user goes through Nested App Authentication against your Entra app, which is a per-user delegated flow. That flow pairs with the app's Azure Cognitive Services `user_impersonation` permission, and the audience of that permission is `https://cognitiveservices.azure.com`. In the add-in manifest, the app's ID goes in `graph_client_id` and the scope in `entra_scope`.